Statistical verification with Claude in Claude.ai requires two inputs from the user. The first is the published manuscript, for example a PDF, which holds the claims to be checked. The second is the underlying raw or supplementary data, for example XLSX files, on which Claude reruns each analysis. Both are required context: with the pair in hand, Claude can check every statistical claim and show how thoroughly the analysis supports the paper's conclusions.